**Do not report "nothing changed" after a server error on a plugin switch**

A deployment job that sees a `5xx` while moving Claude Enterprise members to another plugin version could wrongly announce that they are still on the old one. The switch may have gone through despite the error. The job can send the same request again without harm, backing off between attempts and stopping at a cap of its own choosing. Its last step before stopping should be `GET /v1/organizations/plugins/{plugin_id}`, reading `served_version_id`. This handling applies to the Plugins API's served-version change, `POST /v1/organizations/plugins/{plugin_id}`.